**Getting a box score or the standings from Claude**

A fan who wants a live score, a recent result, the next games on the schedule or a league's standings and rankings can ask Claude, which can also go as deep as box scores and player stats. Golf and NASCAR are the exceptions, with no detailed game stats. The answer comes as text whichever platform is used, because there is currently no visual widget for it, unlike weather and recipes on web and desktop. The Claude apps call this capability sports scores.